**Copying `fallbacks` and `speed` into a manual retry**

*My refused Claude request had both a `fallbacks` setting and `speed: "fast"`. Do they always have to go when I resend it myself?*

Each has its own condition. Take out `fallbacks` when the retry sends a credit token, the token that redeems fallback credit from the refusal. Take out `speed: "fast"` unless you have fast mode on the fallback model, in which case it can stay, subject to the rules for fallback with fast mode.

Be conservative with other edits on a credit retry. Redeeming a credit permits only the changes that the fields-that-must-match rules allow, so check those rules before you tidy up anything else in the request.